An accountant who approves commands for a payroll-export agent leaves for a two-week holiday with one request unanswered. The agent had already written several spreadsheets in its working directory, and the developer wonders what will be left.

In Claude Managed Agents on Amazon Bedrock (beta), the confirmation request itself stays open: a session waits with no time limit until the client responds or interrupts it. The spreadsheets are less safe. On Amazon Bedrock AgentCore Runtime, each session has its own container, and a long wait can outlast that container along with the files in it.

The application should therefore not leave waiting calls unattended. It can route the request to another approver and send that person's answer, one confirmation per request, or interrupt the session when nobody is going to respond.